**Q: I've written plenty of webhook handlers. For buttons on a Zoom Team Chat bot card, I figured a visible label is all a button needs and I can sort out the click later. Is that fine?**

No, a label alone isn't enough. The team-chat skill in the partner-built Zoom plugin for Claude names this among its common pitfalls: buttons must include a `value` that your app can route on when it receives an interaction webhook.

Buttons live in `actions` blocks inside `content.body` of a message card, the JSON structure used for Zoom Chatbot API messages. When you define a button there, set its `value` to something your webhook handler can use to decide which action to run. An approve button and a reject button, for example, would each carry a value that your routing code recognizes.